A songwriter using a lyric and chord-chart app asks the agent for a draft, walks away for lunch, and returns with revisions. The app's developer noticed that the agent's sandbox shut down during the break and began writing code to zip up the drafts after every reply.

Surviving that pause needs no backup code. In self-hosted Claude Managed Agents on Kubernetes and Docker Compose, every session gets its own `/workspace` volume, the storage behind the agent's working directory. The sandbox stops when the session goes idle, and the next sandbox for that session finds the same files, so the chord charts are still in place after lunch. Another songwriter's session uses a separate volume.

Volumes don't last forever. Docker Compose removes an idle session's volume 7 days after its last turn if no tool call is waiting, and Kubernetes keeps it until the session ends or passes an idle limit that you set.